# How to Delete a Pending Invite with Anthropic's Beta Organization API

An invite asks a user to join an organization. Anthropic's beta organization API removes one through the Delete Invite operation, which applies to a pending invite.

**Step 1: Send the request.** Put the invite's ID in place of `{invite_id}` and use the `DELETE` method.

```
DELETE /v1/organizations/invites/{invite_id}
```

**Step 2: Check the type.** The `InviteDeleteResponse` object describes the deletion. With a placeholder standing in for the real ID, its three fields look like this:

```json
{
  "type": "invite_deleted",
  "invite_id": "<ID of the Invite>",
  "id": "<ID of the Invite>"
}
```

The `type` field gives the deleted object type. For Invites it is always `"invite_deleted"`, which is also its default value.

**Step 3: Read the ID from `invite_id`.** This field is a string that holds the ID of the Invite. A second string field, `id`, appears beside it and always carries the same value, but `id` is deprecated. Anthropic's API reference marks it with the note "Use `invite_id` instead; `id` always has the same value."

**Step 4: Update code that reads `id`.** A program that takes the deleted invite's ID from `id` can switch to `invite_id`. Because the two fields always match, the program receives the same string after the change and no longer depends on a deprecated field.